# `allowedProviders` and API provider limits in Claude Code

`allowedProviders` is a setting in an organization's managed settings that can leave a user without any sign-in that works where they are. Claude Code reports that as `Your organization's managed settings (allowedProviders) leave no sign-in you can use here`. Two related configuration warnings describe limits on API providers. `Your organization's managed settings allow Claude Code to use: <providers>` names the permitted providers, and `Your organization's managed settings allow Claude Code to use no API provider at all` means none are permitted.